An executive assistant is tired of approving calls to Microsoft 365 in Claude Desktop on 3P (the third-party deployment). Her administrator added a broad wildcard rule, yet the tool that sends mail is still not pre-approved.

The rule sits in the `toolPolicy` of a `managedMcpServers` entry, the key through which an organization pushes MCP servers to users. There, `allow` pre-approves a tool, within limits. Microsoft 365 tools that send or schedule need an exact name set in MDM or the Admin Console, and so do GitHub tools that cannot be undone. A pattern with `*` is not an exact name, so the administrator sets `allow` on the sending tool's full name in one of those two places.

Two more limits remain: `allow` does not pre-approve tools in Code, and Auto mode's safety check still applies.